Searching through her agent's definition, a developer at a real-estate photography service cannot find where to describe the sandbox. She has a floor-plan labeling agent and an invoice-drafting agent, and she had assumed that each would carry its own copy of the sandbox details.

In Claude Managed Agents, Anthropic's hosted agent product, the sandbox is not part of the agent config. The agent config covers tools, skills, model and system prompt. The sandbox, meaning the place where tools execute, is described in a separate environment config, and that config is reusable across agents.

So she writes two agent configs and one environment config, and both agents use that one environment. Sharing the config does not put them in one running container: with Anthropic's hosted sandbox, a container is provisioned per session, and each run of either agent is its own session.